Nothing improves Claude's ticket classification more effectively than examples, but a lone prompt might not hold enough of them when customers write in about widely differing things. A way around this is to keep the examples in a dataset and, for each incoming ticket, fetch those that resemble it most closely. The technique is similarity search retrieval, and it runs on a vector database.